**Overriding the environment in code on Anthropic-managed Google Cloud**

To target a different project or workspace from the one in the environment, pass it when constructing the client; the constructor's value wins. This holds for the beta SDK clients of Claude Models on Google Cloud (Anthropic managed), with spelling that varies by language. Go capitalizes the names as `Project` and `WorkspaceID`. TypeScript and PHP write `project` and `workspaceId`. Python and Ruby write `project` and `workspace_id`.

```go
client, err := googlecloud.NewClient(ctx, googlecloud.ClientConfig{
	Project:     "my-project",
	WorkspaceID: "wrkspc_...",
})
```

```typescript
const client = new AnthropicGoogleCloud({
  project: "my-project",
  workspaceId: "wrkspc_...",
});
```